**Why does a group ID that worked last week now return "Group not found." from the Compliance API?**

The record is no longer readable with your key. The Compliance API's organization, role, and group endpoints answer with a 404 of type `not_found_error` when the ID in the path (`org_uuid`, `role_id`, or `group_id`) either does not exist or has dropped out of the organization tree that the calling key can read. IDs do go stale: groups and roles can be deleted, and an organization can be unlinked from its parent tree.

Expect little detail in the role and group cases, where the messages are just `Role not found.` and `Group not found.` Only the organization message echoes the ID back:

```text
The "ce86b5f3-7c16-48b3-a9f3-e1d2c4b8a0f1" organization does not exist or the requester is not authorized to access it.
```